# Design note: recording archived workspaces from the Claude API response

An internal admin tool archives workspaces through the beta Archive Workspace endpoint of the Claude API's organization API and keeps a history row for each one. This note maps the endpoint's response to that row.

**Success condition.** The tool writes a row on HTTP 200, when the body is a `BetaWorkspace` object, which is the API's description of a workspace. The object has `type` equal to `"workspace"`, an `id` in the style of `wrkspc_01AbCdEfGhJkLmNpQrStUvWx`, and an `archived_at` timestamp. The tool keys each row on `id` and takes the archive time from `archived_at`.

**String fields.** In the endpoint's example response, the other top-level strings are `compartment_id`, `created_at`, `display_color`, `external_key_id`, `name` and `user_profile_id`. Each gets its own column. The remaining fields, `tags`, `data_residency` and `inference_data_privacy`, are objects and are stored as JSON.

**The two settings objects differ in shape.** The example's `data_residency` maps keys directly to strings:

- `allowed_inference_geos` is `"unrestricted"`.
- `default_inference_geo` is `"global"`.
- `workspace_geo` is `"us"`.

The example's `inference_data_privacy` adds one level of nesting, because every entry is an object with a `type`:

- `human_review.type` is `"disabled"`.
- `safeguards_storage.type` is `"internal"`.
- `transcripts_storage.type` is `"internal"`.

Display code therefore reads `data_residency.workspace_geo` directly but must go down to `inference_data_privacy.human_review.type` for the review setting. All of these values describe one example workspace, so the tool saves what each response contains and hard-codes none of them.